**My Claude API federation rule matches on `azp` with the correct client ID, yet the Entra token is always denied. If a claim is absent, isn't that condition skipped?**

No. An Anthropic federation rule, the Workload Identity Federation record listing the claims a token must have, can never pass when it names a claim the token doesn't carry. Your symptom fits a token version problem. Microsoft Entra v1.0 tokens put the client ID in a claim called `appid`, and not in `azp`, so a rule written for `azp` fails against them even when the ID value is right.

Decode a real token from your workload and read `ver`. If it is `1.0`, the client ID is under `appid`. Check that every claim name in the rule appears in the decoded token.